**Matching the cloud sandbox directory layout on your host**

Anthropic's cloud sandboxes keep skills and repositories in `/workspace`, and a Linux worker host for Claude Managed Agents self-hosted sandboxes (beta) uses the same path after `sudo mkdir -p /workspace && sudo chown "$USER" /workspace`. A Mac cannot create it because the root volume is read-only, so use a folder in your home directory, and add its full path (`echo ~/workspace` prints it) to the system prompt of an agent that uses skills:

```bash
mkdir -p ~/workspace
ant beta:worker poll --workdir ~/workspace
```

The flag that selects the directory is `--workdir`, which falls back to the current directory when absent.